**Am I right that in the Zoom plugin's Redis example, the client ID and secret go in a Basic auth header rather than in the body of the token request?**

That's right. The Server-to-Server OAuth token request in the Redis example of the Zoom plugin, a partner-built Claude plugin in Anthropic's knowledge-work-plugins repository, joins `ZOOM_CLIENT_ID` and `ZOOM_CLIENT_SECRET` with a colon, base64-encodes the result, and sends it in an `Authorization: Basic` header:

```javascript
'Authorization': `Basic ${Buffer.from(
  `${ZOOM_CLIENT_ID}:${ZOOM_CLIENT_SECRET}`
).toString('base64')}`
```

The `getToken` function then returns `response.data`, which contains three fields: `access_token`, `expires_in` and `scope`. The first two are the ones that the example passes on when it caches the token in Redis.